**Q: My cost spreadsheet assumes cached prompt reads are always 10% of the input price. Still right for Claude Fable 5.1?**

That assumption overstates the cost. Prompt cache read pricing differs by model, so one multiplier can't cover them all. On Claude Fable 5.1 and Claude Mythos 5.1, a cache read costs $0.25 USD per million tokens, which is 0.025x their $10 base input price. The 0.1x figure in your spreadsheet is what other models charged when these two launched on September 1, 2026.

Only the read price was cut. Cache write pricing on Claude Fable 5.1 and Claude Mythos 5.1 is unchanged, so leave that column alone and make the read rate a per-model value.